**One credential, several workspaces**

Ingrid's agency builds Claude integrations for three brands, each in its own workspace. Her credential covers all three, and her PHP worker needs a way to say which workspace a given call is meant for.

Version 0.47.0 of the Anthropic PHP SDK, released on 2026-09-04, added a `workspace_id` request option for multi-workspace credentials. On 0.47.0 or later, the worker sets `workspace_id` in a request's options to name the workspace for that call.

Two other changes in the release are worth knowing before she upgrades. Usage reports gained Claude Tag category and user breakdowns. The limit on a refresh token in a Managed Agents vault, which holds credentials, was raised to 8192 characters, so a long refresh token from a client's system fits as long as it stays within that length.